**When an MCP server needs input in the middle of a request**

While handling a `CallTool`, `GetPrompt` or `ListResources` request, a Model Context Protocol (MCP) server may need sampling, elicitation or listRoots from the client. In the design of SEP-2575, a Final proposal dated 2025-06-18, the server does not issue a standalone request for any of these. It answers with the needed input requests packed inside its response, and the client fulfills them and sends the original request again. That response type, defined by SEP-2322 (MRTR), is `IncompleteResult`. Later protocol changes appear in the current specification.